**`service_tier` and `inference_geo` are `null` on some rows from `/v1/organizations/analytics/usage`. Bug? And can I filter to the rows without a geo?**

It's expected. When usage has no inference geo or no service tier, the beta Usage and Cost Analytics API reports `null` for that dimension. The legacy Usage and Cost API filled those gaps with placeholder values: `inference_geo: "not_available"` and `service_tier: "standard"`. Code that compares against those strings to find such usage needs a null check instead, and usage without a tier no longer gets folded into your `standard` total.

Filtering still uses the old word. Send `inference_geos[]=not_available` to select the rows that have no inference geo, even though those rows display `null` in the response.